**Q: The native binary is right there on disk, but the TypeScript Agent SDK fails to spawn it. What's going on?**

A likely cause is a libc mismatch, where the binary was built for a different C library than the host uses: a musl binary on a glibc host. Version 0.3.178 of the Claude Agent SDK for TypeScript made spawn failures on an existing native binary explain this likely mismatch, so on that version or later the error message points you to it.

The same error suggests setting `options.pathToClaudeCodeExecutable`, the option that tells the SDK which Claude Code executable to run. Point it at a binary that suits your host. The message presents the mismatch as the likely cause, not a certain one, so confirm which libc your host uses.